**Q: What gets reported when I hit Insert on a Claude-written email draft in Outlook?**

Claude for M365 in Outlook counts the press with a metric sent to Anthropic. From fixed sets of values, the metric says:

- whether the email being written is HTML or plain text, or that Outlook didn't say
- which Office call put the draft's text in, or was refused
- in broad ranges, how long before the press Outlook last reported that another item was open, or that it hasn't since the add-in loaded
- in classic Outlook for Windows, which range of builds Office's build number falls in

Usage events and diagnostic traces don't include these labels. They do include Office's version.